Lena administers build machines at a game studio, and the agent's sandbox work runs on those machines. She is writing the worker that carries out each tool call, and she has two questions: how to report the outcome, and whether every requested call should run.

In Managed Agents (beta) on the Claude API, the `user.tool_result` event provides the result of an agent-toolset tool execution. It is only valid on `self_hosted` environments, where sandbox-routed tools are executed by the client rather than the server. That describes Lena's setup, so her worker posts results to `POST /v1/sessions/{session_id}/events`.

Not every call should run on arrival. The worker checks the `agent.tool_use` event first and runs the call only if its `evaluated_permission` is `allow`, or after a `user.tool_confirmation` event allows it. A call marked `ask` stays unexecuted until that confirmation has allowed it.